**I grepped our repo, found `cache_control` in the Claude API calls and ticked the caching box. Done?**

Only half of the check is done. The search tells you that `cache_control` breakpoints, the markers that set up prompt caching, exist in the request code. The second half is seeing what happens in practice. Look at what `cache_read_input_tokens` and `cache_creation_input_tokens` report on real traffic: the first counts input tokens read from the cache, and the second counts input tokens written to it. The caching part of a code-based cost profile pairs the breakpoints with those two numbers. If your application logs `response.usage` per request, a representative day of logs is the place to look.